# Groups, Contact Groups and Divisions in the Zoom Users API Compared

Three of the four tags in the Zoom Users API deal with collections of users rather than individual accounts. The Users API reference in the partner-built Zoom plugin of Anthropic's knowledge-work-plugins repository counts 21 operations under Groups, 8 under Contact Groups and 7 under Divisions. The fourth tag, Users, holds the other 35, for a total of 71 operations over 41 path templates.

| | Groups | Contact Groups | Divisions |
|---|---|---|---|
| List and create | `/groups` | `/contacts/groups` | `/divisions` |
| GET, PATCH, DELETE one | `/groups/{groupId}` | `/contacts/groups/{groupId}` | `/divisions/{divisionId}` |
| Membership path | `/groups/{groupId}/members` | `/contacts/groups/{groupId}/members` | `/divisions/{divisionId}/users` |

All three share the same outer shape, with GET to list and POST to create at the collection path. They differ in how membership works.

Groups accept GET and POST on the members path, while an individual member is updated with PATCH or deleted with DELETE at `/groups/{groupId}/members/{memberId}`. Groups also have admins, listed and added at `/groups/{groupId}/admins` and deleted at `/groups/{groupId}/admins/{userId}`, and channels, listed with GET `/groups/{groupId}/channels`.

Contact groups sit under their own `/contacts/groups` prefix, apart from the `/groups` endpoints, even though both use a `{groupId}` placeholder. Their members path takes GET, POST and DELETE directly, so removal happens on `/contacts/groups/{groupId}/members` itself.

Divisions use the word `users` instead of `members` in the path. GET `/divisions/{divisionId}/users` lists division members (`listDivisionMembers`), and POST on that path assigns a division (`assigndivisionMember`).